If you type a message while Claude is in the middle of a turn, Claude Code may have no restore point attached to that message. Restore points, called checkpoints, come with prompts that start a turn, and a mid-turn message can lack one. When you run `/rewind` and look through the menu's list of prompts, a message in this situation carries the label **No code restore**.